**We came back to the original Claude model after a detour, and `prefix_diff.py` says `predecessor_missing`. Can we get the reasoning back?**

Not if your harness removed it. Stripping thinking blocks at a model switch, or rebuilding the history from what each model was shown, loses the reasoning permanently, so it is unavailable when the conversation returns to the model that produced it. `prefix_diff.py`, the script that compares pairs of requests for preserved-thinking breaks, shows the blocks as removed, and `predecessor_missing` is the pattern it uses when they were taken from the middle. This is an ordinary prefix break (the earlier conversation changed) with the switch as its trigger. Stop stripping: the Claude API already leaves out blocks the current model cannot read.